`type: "cloud"` combined with `limited` networking yields a Claude Managed Agents (beta) environment, a reusable container template, that runs in Anthropic's infrastructure and denies network access by default. This TypeScript SDK call opts in to package managers and to the agent's configured MCP servers:

```ts
const env = await client.beta.environments.create({
  name: "my_env",
  config: {
    type: "cloud",
    networking: { type: "limited", allow_package_managers: true, allow_mcp_servers: true },
  },
});
```

The SDK adds `managed-agents-2026-04-01` on its own, so the call does not mention it.